**The `spend` and `pooled_spend` tables**

In the Claude apps gateway's PostgreSQL database, `spend` holds period-to-date spend counters for each principal (an identity the gateway tracks, such as a signed-in developer). `pooled_spend`, which exists from gateway v2.1.316, holds each group's monthly spend against its pooled budget. Both tables record amounts in cents. One setting controls how long both are retained: `admin.spend_retention_months`, which defaults to 13.